**After the outage is fixed, what does the Engineering plugin's incident workflow actually produce?**

The last of the four phases in the incident-response skill of Anthropic's Engineering plugin is Phase 4, Postmortem. It produces a blameless postmortem document, meaning one that focuses on systems and processes and not on individuals. The phase includes a reconstruction of the incident's timeline and a root cause analysis using the 5 whys, a technique of asking why the symptom occurred and then why each successive cause occurred until the root cause is reached. It also yields action items, each with an owner. This mode generates the document from incident data:

```
/incident-response postmortem
```